`CMA_STORE__MIGRATE_GRANT_TO` is what you set when you run `cma-server migrate` yourself for a self-hosted Claude Managed Agents server and the servers' database role lacks privileges on the new risk detection tables. Its value is the servers' role. Run the command as the role that owns the tables, and then restart the servers.